Claude has just finished a plain text reply, and the application wants to add an operator instruction. Placing `{"role": "system", ...}` straight after that reply is not allowed in the Claude API, so the instruction goes after the next user message instead. The exception is an `assistant` message whose ending is server-tool use, which a system entry may follow directly. This is the rule for what comes before a mid-conversation system message, a feature limited to models that support it.